When a looping clip in QuickDesign doesn't justify the extra quality of Kling 3 Pro, the QuickDesign skill offers a cheaper family member for simpler animation, `kling-3-standard`. A different need, editing at a set price, is covered by an operation that costs a fixed 64cr and that the skill calls niche; in the QuickDesign CLI its slug is `kling-o1-edit`.